Halfway through a long research session, a market analyst's developer wants to change what the agent can use. She would also like to swap its model and instructions without starting over.

Only part of that is possible. In Claude Managed Agents (beta), the Update Session endpoint, `POST /v1/sessions/{session_id}`, has an `agent` body parameter for changing the agent configuration mid-session, but only `tools` and `mcp_servers` are updatable. The model and system prompt cannot be changed this way.

Two conditions apply. The session must have been created from an agent or deployment reference, and it must not be running when the update is sent. If the agent is in the middle of work, she has to wait. This body clears both lists:

```json
{
  "agent": {
    "tools": [],
    "mcp_servers": []
  }
}
```